`search_products` and `get_product_details` are read tools of storefront-mcp-server, the MCP server for hosted shopping agents in `anthropics/commerce-agents`, and both record provenance when they are called. A third read tool, `get_orders`, contributes as well, because the order items it returns count as provenance. The server keeps one provenance record per connection, and cart writes such as the provenance-gated `add_to_cart` are gated on provenance.